"a login goes in single quotes inside a condition" is a policy file refusal from Claude Approvals, the GitHub pull request check that reports who still has to approve. If the word in question is a login, wrap it in single quotes:

```
"pr/opened_by = 'ana-acme'"
```

A bot takes a different form. Write `bot:` followed by the bot's name, without quotes around it:

```
"pr/opened_by = bot:dependabot"
```

The refusal must be fixed, since a single one makes the whole policy file unusable.